**Is API Access Management in Okta really needed just to let one service call Claude? We only use Okta for basic things today.**

Yes. Enabling API Access Management in your Okta organization is a prerequisite for Workload Identity Federation with the Claude API, the setup in which a workload trades an Okta-signed JWT for a short-lived Anthropic access token.

The requirement follows from where the JWT is issued. It must come from an Okta custom authorization server, which includes the built-in `default` one, and custom authorization servers require API Access Management. Falling back to the Okta org authorization server does not avoid this, because Okta publishes no signing keys for the tokens it issues and external parties cannot validate them. Confirm that the feature is enabled before configuring the audience, scope and access policy.